A patent-search product has a lead agent that caps fetched page text at 20000 tokens, and a helper that reads long filings with a cap of 50000. The developer assumes the smaller number wins and starts writing code to split documents.

That code is unnecessary. In multiagent Claude Managed Agents sessions, domain lists are combined across agents, but `max_content_tokens` and `user_location` are not. The first caps fetched text entering context for `web_fetch`, and the second sets an approximate location for `web_search`. Each resolves in order: the agent's own value, then its caller's, then the coordinator's (the lead agent's).

The helper, a roster agent, has its own `max_content_tokens` of 50000, so 50000 applies. If it set none, it would use its caller's value, and failing that the coordinator's. Roster entries of `{"type": "self"}` follow the coordinator.